**Seeing how far a background eval has come**

While an eval of a Claude-powered app runs in the background during `/claude-api hillclimb`, the user may ask for a status. The answer should be a single line drawn from the runner's own output, without narration. At 30-second intervals the scaffold's runner emits `k/N done ... ~Ns left`, showing work completed and estimated time remaining. A copy is kept in the round's directory as `vN/progress.txt`.